An IT administrator drafting a rollout timeline wants to separate two questions: how fast employees can get accounts, and how long the security work takes. League's experience, reported in Anthropic's case study, shows the two moving at different speeds. The healthcare company signed its Claude Enterprise agreement on a Friday and had the whole company live by Monday. Security took longer. Signy Roland, League's AVP of AI Transformation, said "it took us less than a quarter to stand up all of the security things we needed to become AI-native." League keeps patient data in a separate environment that Claude does not have access to, and it placed strict limits on what agents could do as controls were put in place.